When a query fails, Amara's library catalog assistant resends the identical prompt, with nothing about what went wrong.

The Python function `generate_prompt_with_self_improvement(query, max_attempts=3)` in the Claude Cookbook's Text to SQL guide (September 23, 2024) changes the prompt after a failure. The first attempt uses `generate_prompt_with_rag`, which builds a prompt from only the schema columns relevant to the question (Retrieval Augmented Generation). Later attempts send Claude the error message, `feedback`, and the failed query, `sql`:

```python
for attempt in range(max_attempts):
    if attempt == 0:
        prompt = generate_prompt_with_rag(query)
    else:
        prompt = f"""
        The previous SQL query resulted in this error: {feedback}
        Analyze the error and provide an improved SQL query.
        Original query: {sql}
        Explain your changes in <thought_process> tags and provide the corrected SQL in <sql> tags.
        """
```

Both prompts request `<sql>` tags, so the same extraction code handles every response.